Claude Fable 5.2, Claude Fable 5.1 and Claude Fable 5 support data residency on every platform that lists the feature: the Claude API, Claude Platform on AWS and Claude Models on Google Cloud (Anthropic managed). Data residency includes `inference_geo`, which sets where model inference runs. The Fable models have it in the Messages API on all three platforms, and in Claude Managed Agents on the Claude API and Claude Platform on AWS.